# How to declare auto-connect support on a Claude connector listing

Auto-connect is Claude's name for Enterprise Managed Auth, which connects the users of a Team or Enterprise organization to an MCP connector by sending a signed identity assertion to the connector's authorization server in place of OAuth consent. The connector directory labels listings marked as supporting it **Auto-connect**, and Anthropic gives that mark only to Verified listings.

## Confirm three things first

- Every pre-launch test case passes for each kind of assertion your server accepts.
- Your admin settings let a customer's administrator set trusted issuers.
- Both your listing and your setup documentation are published.

## Make the declaration

Work in the developer portal at https://claude.ai/directory/manage.

1. Open your listing. On the **Auto-connect** card, click **Declare support**.
2. Select **My server accepts ID-JAG tokens (jwt-bearer grant)**. ID-JAG is the Identity Assertion JWT Authorization Grant, and selecting this option checks your server's metadata.
3. Under **Identity sources your server accepts**, select **IdP-managed** (assertions issued by the customer's identity provider), **Claude-issued**, or both.
4. If you selected **Claude-issued** and you use tenant IDs (`aud_tenant`), set **Tenant ID field in Claude-issued setup** to **Required** or **Optional**.
5. Put the URL of your setup documentation in **Setup guide for admins**, then save.

## After you save

Anthropic may review the declaration before it marks the listing. When your server's metadata doesn't list the ID-JAG grant profile, that review always happens.